**Full list of storage destination statuses?**

*Writing an internal wiki page on EFS customer-owned storage. Need every Console label and where to see them.*

There are six, for Amazon S3 and Google Cloud Storage buckets used with Enterprise Frontier Safeguards (EFS, beta):

- **Needs setup:** **Test setup** hasn't passed.
- **Ready:** it passed, and no workspace uses the bucket.
- **Active:** a workspace is set to use it.
- **Failed last check:** the most recent check didn't pass.
- **Draining:** no workspace uses it now, but one did.
- **Deleting:** Anthropic is finishing a delete, and you can't use it.

To see them, open the Data retention page in the Claude Console (https://platform.claude.com/data-controls/retention), select **Organization** at the top, and look under **Storage destinations**.